**RBAC Groups API: availability**

The RBAC Groups API is the part of the Claude API that works with RBAC (role-based access control) Groups, and it is available only to Claude Enterprise organizations. The restriction covers its Get RBAC Group endpoint, `GET /v1/organizations/rbac_groups/{rbac_group_id}`, which retrieves a group by ID. An organization that is not a Claude Enterprise organization does not have access to this API.